**Q: My code expects Claude's reply to be one text block. Does that still hold once I turn on extended thinking?**

It doesn't. With extended thinking enabled in the Claude API, the assistant message changes from a simple text block to a structured response with two parts. First comes a thinking block, which holds the reasoning Claude worked through. After it comes a text block, which holds the final answer.

Suppose your server sends "Write a short guide on recursion". The assistant message then contains a thinking block followed by a text block such as "A Guide to Recursion". Code that assumes the message opens with the answer needs updating, and this more complex response handling is one of the known trade-offs of extended thinking.